Some candidate configurations in a Claude cost search can be ruled out without running the eval even once. A developer weighing several model and effort combinations can compute their costs from the listed prices first, and the result may remove entire options from consideration. Because this happens ahead of any eval spend, it belongs at the start of the search. The practice is paper arithmetic with the rate card.